A coworking space's room tool dumps everything it knows: amenities, photo captions, cleaning history and a sentence on whether the room is free. The scripts that Claude writes to compare rooms have to hunt for that one answer in loose text.

Those scripts come from programmatic tool calling on the Claude API, where Claude calls tools from a code execution container (`code_execution_20260120` or later) and deserializes the results in code. Three design habits help. Return structured, machine-readable data such as JSON. Include only the necessary fields, which keeps processing overhead low. Document the output format in detail in the tool description, covering JSON structure and field types.

A trimmed result looks like this:

```json
{"room_id": "R4", "seats": 8, "free": true}
```

A matching description reads: "Returns a JSON object with `room_id` (string), `seats` (integer) and `free` (boolean)."